**Decision guide: mapping with Felt Maps when the data is not in a database**

Felt Maps is a Claude marketplace plugin (claude.com/marketplace/plugins/felt-maps) for mapping and analyzing geospatial data. By the listing's account, Felt is "a modern GIS platform for creating, analyzing, and sharing interactive maps," where GIS stands for geographic information system. The questions below match common starting points to the plugin's tools, going by the tool names.

**Is the data in a file?** Claude can upload files through Felt's MCP (Model Context Protocol) server. The two tools whose names mention uploads are `prepare_file_upload` and `upload_contents_to_map`.

**Does the data live at a web address?** The plugin has `import_layer_from_url`, and a companion tool named `refresh_url_layer`.

**Is the needed data public background material?** The listing says Claude can tap into Felt's curated library of public datasets. That library covers boundaries, demographics, infrastructure and climate, so a user who needs data in one of those four areas can ask Claude to look there.

**Is there a map to hold the data yet?** For a new one, the relevant tool is `create_map`. Existing maps are addressed by `list_maps`, `get_map` and `update_map`.

**What happens to the map afterward?** The plugin includes `share_map` for passing it to others and `delete_map` for removing it.

One further tool, `who_am_i`, appears first in the plugin's tool list and belongs to none of these cases.